**`estimated_cost` in the Claude Code Usage Report**

`estimated_cost` belongs to each entry of `model_breakdown`, the per-model array in records from the Claude API's beta endpoint `GET /v1/organizations/usage_report/claude_code`. Its `amount` is an estimate of the cost of using that model, expressed in minor currency units such as cents for USD. Its `currency` is the currency code, for example `USD`.

```json
"estimated_cost": {
  "amount": 186,
  "currency": "USD"
}
```

This example means an estimated $1.86, not $186.